Priya is a product manager at a travel company that is releasing a Model Context Protocol (MCP) server. The draft listing is named after one engineer's personal GitHub username, and she would rather see the company's own domain at the front of the name.

That prefix comes from the login method. When publishing to the MCP Registry, the preview-stage metadata catalog for MCP servers, GitHub authentication requires names that start with `io.github.your-username/`, as in `io.github.my-username/weather`. GitHub is only one option, though: the Registry supports other authentication methods. One of them, DNS authentication, enables custom domains for server name prefixes, which is what Priya wants.

Her team needs to pick the method and the name together. If the authentication method doesn't match the name's namespace format, publishing fails with "You do not have permission to publish this server".